How much header handling a Spend Limits API call needs depends on the client. Developers who go through the SDK or the `ant` CLI have `anthropic-version` sent on their behalf. Those who call this Claude Enterprise API with cURL supply two headers themselves: `anthropic-version`, plus `x-api-key` holding the Enterprise Admin API key.